Permission rules, hooks, and `env` values committed to a repository's `.claude/settings.json` can all go unused in one kind of Claude Code cloud session, even when only a single repository is involved. That kind of session is a cloud thread in a project. The repository count makes no difference there: whether the project holds one repository or many, none of those three parts of the shared settings file apply to the thread.